Someone who wants to reach math questions through Claude can find an option for that among the plugins in the Claude marketplace on claude.com. The plugin in question is Eedi, and it can be added to Claude from its marketplace page. Access to "Eedi's high quality math questions" is what the page offers, with the judgment about quality being the listing's own claim.